Delegation tools are given to a coordinator agent automatically in a Claude Managed Agents multiagent session (beta), and the coordinator decides when to use them. A developer shapes those decisions with written guidance. For a research team, that might say to give each source to a reader agent, run a stated number of readers in parallel, write the final synthesis personally, and skip delegation for quick single lookups. Guidance on recipients, concurrency, retained duties and jobs too small to hand off belongs in the coordinator's `system` prompt.